**Claude Code "Common workflows" vs "Best practices": which one should I read?**

Pick by what you need. Common workflows gives step-by-step guides for the core tasks in Claude Code, so open it when you have a job in front of you and want to be walked through it. Best practices covers prompting patterns and project setup, so it suits you better when you want to phrase requests well or prepare a project for Claude Code.

Both are published by Anthropic, and both are among the resources behind the Claude Code prompt library, the page of copy-paste prompts. For more depth on a pattern from that library, such as giving Claude a way to check its own work, Best practices is the one to read.